RocketReach's connector for Claude can check whether an email address is verified and can receive mail. Its Claude marketplace listing includes this check among the connector's uses, and the connector's tool list contains `email_verify`. Verified contact data is also central to the listing's tagline, "Verified work emails and phones from 700M+ contacts."